`anthropic[google_cloud]` in Python and `@anthropic-ai/google-cloud-sdk` in TypeScript provide `AnthropicGoogleCloud`, the beta SDK client for Claude Models on Google Cloud (Anthropic managed). That offering is the Claude API run by Anthropic and reached through your Google Cloud project.

Install the Python package with pip:

```bash
pip install -U "anthropic[google_cloud]"
```

Install the TypeScript package with npm:

```bash
npm install @anthropic-ai/google-cloud-sdk
```